**The `session.state` event**

`session.state` is an event for mods, the plugin code that extends Claude Code through `$` calls and hooks. Its states are busy, waiting and idle. Claude Code 2.1.333 (November 30, 2026) added the event together with a `state` value on `$.session.info()`. Hooks that already listened on `*` or `session.*` started hearing `session.state` in that release.